Infrastructure templates for a ferry-timetable assistant let an operator choose any region and any Claude model from two independent dropdowns. The author assumed that every pairing is valid.

Some pairings won't be, because Claude Models on Google Cloud (Google managed) offers different Claude models in different regions. A model that one region carries may be absent from another. There are two places to check what a region offers:

- Model Garden (https://cloud.google.com/model-garden), by searching "Claude".
- Google Cloud's "Anthropic Claude models on Agent Platform" page (https://docs.cloud.google.com/gemini-enterprise-agent-platform/models/partner-models/claude).

The author can use either one to limit the model dropdown to what the chosen region has. One rule can be coded directly: regional endpoints, which send requests only to a single named region such as `"europe-west1"`, serve Claude Sonnet 4.6 and earlier models only.